A backend engineer, Kenji, has three jobs today: fix a flaky test, draft a database migration, and investigate slow queries on a remote build server. His habit has been to put all three into one long conversation with Claude, where the topics blur together and each job waits for the previous one.

The Code tab of Claude Desktop is built for splitting this up. Each conversation there is a **session**, and every session keeps its own chat history. The sidebar lists the sessions and lets Kenji run several in parallel, so he starts one per job. A session can run on his own machine, in the cloud, or over SSH. He keeps the flaky test local, gives the migration to a cloud session, and investigates the build server over SSH.